Brevo is a plugin listed in the Claude marketplace at claude.com/marketplace/plugins/brevo. Its tagline reads "Analyze campaigns, know your audience and create drafts". Adding it connects a user's Brevo account to Claude, so that campaign results, contacts and audience segments held in Brevo can be worked with inside a Claude conversation, and drafts that Claude writes can be saved back to that account.